**Q: Caching saves money, so I've been switching it on for every conversation that uses the advisor tool. Good default?**

It should be conditional. The advisor tool on the Claude API (beta, type `advisor_20260301`) lets an executor model consult a higher-intelligence advisor model mid-generation, and it has a `caching` option. Enable `caching` only for conversations in which you expect three or more advisor calls. If a conversation is likely to involve just one or two consults, leave it off. In practice, estimate the number of advisor calls for each kind of conversation your application runs, and turn the option on for the kinds that reach three.